**When tool definitions fill the context window before the user is heard**

Most of a model's context window can already be occupied before it reaches the user's first message, if a Model Context Protocol (MCP) host is connected to dozens of servers offering hundreds of tools. The space goes to tool definitions alone. This happens with the naive host implementation, which hands the model the definitions from all connected servers as each conversation begins. For a host with only a few tools, the same implementation is a sensible choice.